`ZOOM_ACCESS_TOKEN` is classed as a runtime-only value for Zoom WebSockets integrations by the websockets skill of the partner-built Zoom plugin for Claude, found in the GitHub repository anthropics/knowledge-work-plugins. It is listed apart from the four standard `.env` keys, which are `ZOOM_CLIENT_ID`, `ZOOM_CLIENT_SECRET`, `ZOOM_ACCOUNT_ID` and `ZOOM_SUBSCRIPTION_ID`.

```
ZOOM_ACCESS_TOKEN
```